# Design note: a connector usage panel built on List User Activity

The panel reads `GET /v1/organizations/analytics/users`, which serves organizations on a Claude Enterprise plan and needs an API key with the `read:analytics` scope. Connector activity appears in several fields that measure different things, so the panel keeps them in separate columns.

**Invocations.** For claude.ai, `chat_metrics.connectors_used_count` is the number of MCP connector invocations. It sits in `AnalyticsChatMetrics` beside `message_count`, `thinking_message_count` (messages that used extended thinking) and `shared_conversations_viewed_count` (openings of a shared conversation in a project). For Cowork, `cowork_metrics.connectors_used_count` is the total of connector invocations in sessions. The panel shows it next to `action_count`, the tool actions completed, and `dispatch_turn_count`, the completed turns of the Dispatch background agent.

**Breadth.** The number of different claude.ai connectors a user relied on is `chat_metrics.distinct_connectors_used_count`. It leaves out calls whose connector could not be identified, as well as all calls from organizations with zero data retention. Cowork has its own `distinct_connectors_used_count`, which is approximate over a date range (typical error under 2%) and null on aggregated rows where no distinct count can be computed.

**File transfers.** Two top-level fields, `connector_file_download_count` and `connector_file_upload_count`, count completed connector downloads into any product and uploads from any product. File content that a connector takes or returns inside a tool call is not counted, which excludes the Google Drive, Gmail and Microsoft 365 connectors. A transfer on a day without other activity by the user goes unreported.

The transfer columns carry a label saying that counting begins on 2026-12-14, because an earlier start date covers only the days since then. They render null as "unavailable" instead of 0. Null occurs with a customer-managed encryption key, on a project-filtered row, when no covered day was measured, or when the value cannot be read.